**Q: I'm new to plugins. What do I type to get Claude Code Setup to give me suggestions?**

You write an ordinary prompt. The Claude Code Setup plugin has an automation recommender, the feature that analyzes your codebase and suggests Claude Code automations for it, and you invoke it with prompts like these:

- "recommend automations for this project"
- "help me set up Claude Code"
- "what hooks should I use?"

The first two are general requests, and the third names hooks, one of the plugin's five categories alongside MCP servers, skills, subagents and slash commands. After you ask, the plugin analyzes the codebase and returns its recommendations without changing your files.